# How to track Claude Code session quality surveys in OpenTelemetry

Claude Code records session quality surveys in the event `claude_code.feedback_survey`, which is logged when a survey is shown and when it is answered. These steps get the event into your backend and make sense of it.

**1. Export events.** Turn on telemetry and a logs exporter, then start Claude Code:

```bash
export CLAUDE_CODE_ENABLE_TELEMETRY=1
export OTEL_LOGS_EXPORTER=otlp
export OTEL_EXPORTER_OTLP_PROTOCOL=grpc
export OTEL_EXPORTER_OTLP_ENDPOINT=http://localhost:4317
claude
```

If your organization set **OTLP endpoint** in the Enterprise Admin Console, terminal sessions that export there ignore these endpoint and protocol variables.

**2. Select the survey.** Filter on `event.name` `"feedback_survey"`, then look at `survey_type`, which names the survey behind the event. The value `"session"` is the rating prompt that asks "How is Claude doing?".

**3. Follow one survey from start to finish.** Group by `appearance_id`, a unique ID shared by all events from one survey instance. Within a group, `event_type` marks the lifecycle stage, with values such as `"appeared"`, `"responded"` and `"transcript_prompt_appeared"`.

**4. Read the answer.** On `responded` events, `response` holds what the user selected.

**5. Confirm the override rollout.** If you deployed `CLAUDE_CODE_ENABLE_FEEDBACK_SURVEY_FOR_OTEL` across a fleet, filter on `enabled_via_override`. It is `true` when that variable is set, and it is present on `session` survey events. Compare it as a Boolean, because Claude Code does not emit it as a string.